Moving a Claude Code session off an Anthropic credential profile takes two steps. First, remove `ANTHROPIC_PROFILE` from the environment if it was set to select the profile. Second, supply a different credential, such as a sign-in through `/login` or a key in `ANTHROPIC_API_KEY`. To check the active credential source and see the profile's name, run the `/status` command.